**Custom React UI on a Descope flow**

Building custom UI in React over a Descope flow, an approach called "Bring Your Own Screen" or BYOS, is supported by a skill that reads the flow's JSON. Console exports serve as its input if the Descope MCP (Model Context Protocol) Server is not connected, and the server is used when it is. This skill is `descope-byos-builder`, found in the Descope plugin in the Claude marketplace.